A sales director notices that a customer has gone silent after receiving clarifying questions on a part. She worries the request will quietly drop off the list, and she would also like a price ready in case the customer calls.

The customer-inquiry-intake skill in the Claude for Manufacturing plugin handles the two concerns differently. An inquiry with no customer reply is surfaced as stale, and stale status never cancels, declines or closes it. The skill never closes an inquiry because a customer went quiet.

The price is outside this skill's scope. Its work stops at the registers (the lists of what was never stated and what was stated two different ways), the questions for the customer and the bid/no-bid recommendation. Machine hours, cycle times and costing belong to a different skill, quote-build.